To assemble the universe of strategic and financial buyers for a company, a banker using Anthropic's Investment Banking Plugin runs `/buyer-list [company]`. To describe a company on one page anonymously, in the document known as a teaser, the command is `/teaser [company]`. Both are among the seven slash commands of the plugin, which lives in the anthropics/financial-services repository on GitHub.